**Q: We already have a hand-tuned `claude.yml` in the repo. I only need the secret configured. How do I run the installer without losing my file?**

Run `/install-github-app` in Claude Code as usual and watch for the update prompt. When the repository already contains a `claude.yml` workflow file, quick setup of the Claude Code GitHub Action shows that prompt where the workflow list would normally be.

To keep your file, select **Skip workflow update (configure secrets only)**. After that, skip the pull request step, the final step in which you would otherwise create and merge a pull request carrying the workflow files.